# Preflight checklist: adding a key and a user profile to a Workspace on Claude Platform on AWS

All body parameters of the Claude API's Update Workspace endpoint (`POST /v1/organizations/workspaces/{workspace_id}`, beta organization API) are optional: `data_residency`, `display_color`, `external_key_id`, `inference_data_privacy`, `name`, `tags` and `user_profile_id`. This checklist covers two of them, `external_key_id` for a customer-managed encryption key (CMEK) and `user_profile_id` for a user profile. Neither can be replaced or removed after it is set.

**Before sending `external_key_id`**

- Confirm that CMEK is enabled for the organization.
- Have the AWS KMS key's ARN ready, because on Claude Platform on AWS the ARN is the value to send.
- Verify that the organization's own key is single-Region and shares the Workspace's Region.
- Check which AWS account holds the key. One from outside the Workspace's account can be attached only through an update to an active Workspace.
- Handle errors from this call. The platform validates the key against the Workspace during attachment and reports key-policy problems as an error on the update request.

**Before sending `user_profile_id`**

- Make sure the target isn't the default Workspace, which can't have a user profile.
- Check the Workspace's External Key. If it isn't bound to this user profile, the profile can't be set.
- Update the callers. Every inference request through the Workspace must name this profile afterward, and the API rejects any request that names a different profile or none.
- Plan for the profile's lifetime. Deleting it becomes possible only after all Workspaces that have it are archived.
- Expect no effect from repeats, since sending the same ID a second time changes nothing.